**Reacting to every tool call in Claude Code, successful or not**

Sometimes the tool name is the wrong filter, and a Claude Code hook should run no matter which tool finished, discovering changes itself by running something like `git status --porcelain`. For calls that succeed, register it under `PostToolUse` with the `matcher` left out or given the value `"*"`. Calls that end in failure need a second registration of that hook, under the event named `PostToolUseFailure`.